# Two engineers plan a second cluster for an MCP tunnel

Priya runs the tunnel stack of a Claude Enterprise MCP tunnel on one Kubernetes cluster, installed with Helm and the "Your own CA" option. With that option, the team creates the certificate authority (CA) and gives it to the stack's setup component. Marco is bringing up the same tunnel on a second cluster.

**Marco:** Do I generate another CA for my cluster?

**Priya:** Not necessarily. Clusters can share a CA that was made for this option, under two conditions: it is active on the tunnel, and setup hasn't refused it. Ours meets both.

**Marco:** What does that save me?

**Priya:** You skip creating a CA, and you skip adding it to the tunnel with an Owner. You need the existing `ca.crt` and `ca.key`.

**Marco:** How does the setup component get them?

**Priya:** Swap the `certificates` block in your `values.yaml` for this one:

```yaml
certificates:
  caSecret: tunnel-ca
```

Then change to the directory with the two files and create the Secret. The namespace is your install's name, `mcp-tunnel` in this command:

```bash
kubectl -n mcp-tunnel create secret generic tunnel-ca \
  --from-file=ca.crt --from-file=ca.key
```

**Marco:** That leaves a `ca.key` in my working directory. Should it go to the secrets manager?

**Priya:** I did that when I created the CA: after making the Secret, I moved `ca.key` from the directory where I generated it to our secrets manager. You're reusing the CA, so what you hold is a working copy. Delete it once `tunnel-ca` exists.